**Reporting a spam or malicious MCP server**

Someone who spots spam or a malicious server listed in the MCP Registry (the Model Context Protocol service, in preview) reports it in two places:

1. The package registry underneath the server, for example NPM, PyPI or DockerHub, gets an abuse report.
2. The registry's GitHub repo gets a new issue.

The title of that GitHub issue starts with `Abuse report: `.